**Pairing session: pacing an evaluation run on the Claude Messages API**

**Noor:** My eval sends one long rubric plus a short answer to Claude Sonnet 5.5, thousands of times. It got a ramp limit 429 right after launch. What is that limit measured against?

**Teo:** Our own history. It's the organization's highest per-minute usage of that model in the recent past plus an increment called the step. We may go one step past the peak each minute, so the limit climbs with successful usage until it reaches our rate limit.

**Noor:** Would caching the rubric help?

**Teo:** Yes. Cache reads don't count toward a ramp limit, while uncached input and cache writes do. In Python, with the three token fields in a dict, the counted input is:

```python
counted_input = usage["input_tokens"] + usage["cache_creation_input_tokens"]
# usage["cache_read_input_tokens"] is left out
```

**Noor:** And for the requests that already failed?

**Teo:** Wait at least as many seconds as the `retry-after` header says. Then stay at a rate where calls succeed and raise it by one step per minute at most. For a bulk job like this, begin low and spread the requests evenly instead of sending them all together.

**Noor:** Is there a route with no ramp at all?

**Teo:** The Message Batches API isn't subject to ramp limits. It does have its own rate limits, shared across all models: a requests per minute limit to all API endpoints, and a cap on how many batch requests, meaning the parts of a Message Batch, can sit in the processing queue at once.